A team lead named Gustav finds an unfamiliar token issuer in his Anthropic organization. Before messaging everyone, he wants to know who added it, when, and whether someone changed it since.

List Federation Issuers in the Claude API (`GET /v1/organizations/federation_issuers`, a beta organization endpoint) helps here. In its example response, a federation issuer carries three pairs of audit fields, each a timestamp and an actor ID:

```json
{
  "created_at": "2024-10-30T23:58:27.427722Z",
  "created_by_actor_id": "created_by_actor_id",
  "updated_at": "2024-10-30T23:58:27.427722Z",
  "updated_by_actor_id": "updated_by_actor_id",
  "archived_at": "2019-12-27T18:11:19.117Z",
  "archived_by_actor_id": "archived_by_actor_id"
}
```

Gustav reads the created pair for its origin and the updated pair for changes. To see archived issuers at all, he must add `include_archived=true`. His request needs an OAuth access token with the `org:admin` scope; an Admin API key is not accepted.